**Why a receiving session discards a message**

Four situations lead a Claude Code session's inbox to discard a message sent by another of your sessions. An inbox at its limit of undelivered messages from other sessions reports `its queue of undelivered peer messages was full`. A sender outpacing the per-sender rate gets `you sent faster than that session accepts`. Sending the same recipient an identical message soon after the first yields `it repeated your previous message`. Continuing a long chain of replies that can be cut off, for example one involving a session on a different machine, produces `a relay loop between sessions was cut`.